**Q: How do I cap how long-lived the tokens from our identity provider can be for Claude API workload identity federation, and what's the upper limit?**

Use `max_jwt_lifetime_seconds` on the federation issuer, the record of the external OIDC provider your organization trusts. It sets the largest allowed gap between an assertion's `iat` (issued-at) and `exp` (expiry) claims. Values run from 1 to 176400 seconds, which is up to 49 hours. Assertions from the issuer have to carry both `iat` and `exp`, and one missing `iat` is rejected. You can change the value with the beta Update Federation Issuer endpoint, `POST /v1/organizations/federation_issuers/{federation_issuer_id}`, which needs an OAuth access token with the `org:admin` scope. This body caps the spread at one hour:

```json
{"max_jwt_lifetime_seconds": 3600}
```